**What format should `User-Agent` have when calling Claude's Usage and Cost API?**

*I'm shipping a spend-dashboard integration and heard I should set this header. Does Anthropic suggest a shape, and what's it for?*

Give your app's name, its version, and a URL:

```text
User-Agent: YourApp/1.0.0 (https://yourapp.com)
```

Replace `YourApp`, `1.0.0`, and the address with your own details. The purpose is to identify the integration so that Anthropic can understand usage patterns. In curl, add it with `-H "User-Agent: YourApp/1.0.0 (https://yourapp.com)"` alongside the `anthropic-version` and `x-api-key` headers.

The Usage and Cost API (`/v1/organizations/usage_report/messages` and `/v1/organizations/cost_report`) is a legacy API supported for Claude Console organizations. If your dashboard is a new integration, use the Usage and Cost Analytics API, which is in beta.